**Where do I pick which connectors Claude is allowed to use in Cowork?**

There are two places. Inside a Claude Cowork session, use the "+" menu in the chat box. You can also go to the **Customize > Connectors** page at claude.ai/customize/connectors. Either one lets you control which connectors Claude can use. This is separate from the Cowork permission mode (Manual, Auto, or Skip), which you set in the mode selector and which governs when Claude asks your permission before taking an action with those connectors.